**A helper that needs different tools or skills than the lead**

Say a security helper must have skills and MCP servers that the session's main agent lacks. An unsaved helper defined on the spot, called an inline agent in Claude Managed Agents (beta), can't meet that need, since it borrows the model, tools, MCP servers and skills of the session's agent. Create the security helper in advance with its own model, system prompt, tools, MCP servers and skills, then list it in a `multiagent_20261001` block (a type Amazon Bedrock doesn't accept). An agent set up that way is a predefined agent.